What happened inside the application, and what did the Claude API run? Spans answer both questions. Requests sent by the Anthropic SDK and tools run by its tool runner are recorded in your application, which is SDK tracing. Model requests and tool uses run by the Claude API are reported to your observability platform, which is API tracing. Together they make up OpenTelemetry support, tracing Messages API requests, tool uses and Managed Agents sessions.